**Where does the model's reasoning go, and who can open it?**

Model reasoning from a Claude Platform workspace running the Enterprise Frontier Safeguards beta is kept together with the prompts and the responses. All three are encrypted in Anthropic's format. A reviewer on your team can't read them, and this holds when the bucket that stores them belongs to your company. Anthropic calls this encrypted set Sealed Safety Data. For something readable, your team looks to Transcripts and Safety Cases instead.